Mei runs enablement at a logistics firm and wants a monthly summary that separates brand-new Claude artifacts from updates to existing ones, broken down by kind. So far she has kept a spreadsheet of identifiers seen before.

Each `claude_artifact_published` activity in the Compliance API feed (GET `/v1/compliance/activities`) already carries what she needs. `artifact_type` gives the kind (code, html, react, etc.), and `claude_published_artifact_id` identifies the artifact. The optional `claude_artifact_version_id` is the version that this publish recorded as live. The optional `is_redeploy` is true when the publish updated an existing artifact and false when it created the artifact.

```python
labels = {True: "update", False: "new", None: "unknown"}
row = (activity["artifact_type"], labels[activity.get("is_redeploy")])
```

In this Python snippet, `activity` is one item from the response's `data` array. The third label exists because `is_redeploy` can be missing or null.